**Q: Claude Code GitHub Action + Microsoft Foundry. Which secrets?**

Three Azure values go into the secrets of the repository where the Claude Code GitHub Action runs:

| Secret | Value |
| - | - |
| `AZURE_CLIENT_ID` | The Entra application's client ID |
| `AZURE_TENANT_ID` | Your Microsoft Entra tenant ID |
| `AZURE_SUBSCRIPTION_ID` | Your Azure subscription ID |

The Entra application is the one that you registered with a federated identity credential trusting the tokens GitHub issues to your repository. A user-assigned managed identity works in place of an application, and it has a client ID too. The workflow's `azure/login@v2` step takes these three secrets as `client-id`, `tenant-id`, and `subscription-id`, and signs in with the workflow's OpenID Connect (OIDC) token. Add `APP_ID` and `APP_PRIVATE_KEY` as well if you use a custom GitHub App.